Last week the design team at Noor's company shared its Slack channel with a second workspace in their Enterprise Grid. Since then, Claude's requests from that channel to AWS have been turned away, although nobody touched the access rule.

With Claude Tag's Federated agent access, Claude's identity token has a subject (`sub`) that ends in an agent ID. When a channel is shared with another workspace in the Enterprise Grid, or stops being shared, the agent ID in its tokens can change. If it does, a rule pinned to the old subject stops matching that channel's tokens.

A rule on the organization's **Subject prefix** alone, `wimse://identity.anthropic.com/org/<your organization ID>/agent/`, keeps matching, though it matches all of the organization's agents. Noor can switch to the prefix or pin the new subject, noting that other sessions can use a shared public channel's agent ID.